Daniel, a graduate student, finished installing Claude Code on his Linux lab machine without errors. Yet typing `claude` returns `command not found`. A labmate on Windows gets a message that `claude` is `not recognized`.

Both have the same problem. A shell looks for programs only in the directories listed in PATH, and after a successful install either error means the Claude Code install directory isn't among them. The installer puts the program in a fixed spot:

- macOS and Linux: `~/.local/bin/claude`
- Windows: `%USERPROFILE%\.local\bin\claude.exe`

Daniel therefore needs `~/.local/bin` in his PATH, and his labmate needs the `.local\bin` folder under the user profile. A sensible order is to confirm first that the file exists at that location, then check whether its folder appears in PATH. The PATH fix is permanent, so each of them applies it once.